**Q: My `claude -p` run printed something on stderr about hooks that are "NOT loaded". Are our company's hooks running or not?**

At least one isn't. This block from a non-interactive `-p` run means a managed settings source, part of the policy your organization deploys for Claude Code, holds a hook entry that Claude Code can't load:

```text
Managed settings contain invalid entries, including PreToolUse/PermissionRequest hooks that are NOT loaded; fix or remove each entry:
  <source> (<field>): <message>
```

The hook in that entry doesn't run. Read the lines under the header to see how far the problem reaches: when a line lists the source's `hooks` field as ignored, none of that source's hooks run.